Daniel, who founded an invoicing startup, wonders whether an AI assistant would mention his company when a potential customer asks which product to choose. He also wants to know which websites such answers lean on.

Discovery research in Rampify, a plugin in the Claude marketplace, is built around this question. It has six playbooks: category visibility, comparisons, scenarios, developer workflow, narrative and market opportunity. The playbooks shape the questions a buyer would ask, and those questions are written fresh in Daniel's conversation. Claude then answers them. Rampify's part is to record two results: whether his business comes up in the answers, and which sites get cited. From that record Daniel can tell whether his startup was named in response to buyer-style questions and which sources were referenced. He needs a Rampify account with his site added before running it.